A question that calls for explaining, analyzing, or synthesizing U.S. law is one trigger for the Westlaw research skill in the CoCounsel Legal plugin. A specific request for legal research or Westlaw Deep Research is another, and so is a request for CoCounsel Legal support. In any of these cases the skill is designed to carry the whole cycle on its own, starting the research, polling for completion and delivering the report. In the anthropics/claude-for-legal repository it is named `cocounsel-legal:deep-research`.